Hana watches an agent spend its turns chasing build errors in a half-translated module, and asks a colleague whether each draft really has to build before the agent moves on.

In the Claude Code Migration Kit's `templates/RULEBOOK.md`, it does not. The rulebook template says drafts do not need to compile and tells agents: "Do not run the compiler." The reason is that the compiler grades everything later, in Step 4 of the kit's process. One exception applies. If the target language has a cheap typechecker, such as `tsc` or `go vet`, the team replaces this rule with the "cheap-referee" variant, described in Step 4 of the kit's README and in §0 of `examples/run1-toml/RULEBOOK.md`. Hana checks whether her target has such a tool and keeps or swaps the rule accordingly.